**HTTP 403 in Claude Code and the Claude Agent SDK: an organization mismatch**

In Claude Code and the Claude Agent SDK, a 403 error can mean that the conversation being continued belongs to a different organization. It can happen on any Claude model. The conversation continues only with a credential from its original organization. Before supplying one, unset every key or token issued by another organization, because such a value can take precedence over your other credentials.